**Q: How can I test trust and hostname coverage for a server certificate before it goes on an MCP tunnel (Claude Enterprise, our own CA)?**

With OpenSSL 3, run these where you keep `ca.crt` and `tls.crt`, replacing `docs.abc123.tunnel.anthropic.com` with one of your routes' hostnames:

```bash
openssl verify -CAfile ca.crt -no-CApath -no-CAstore -x509_strict -purpose sslserver \
  -auth_level 2 -verify_hostname docs.abc123.tunnel.anthropic.com tls.crt
openssl x509 -in tls.crt -noout -ext subjectAltName
```

For trust, the first command must print `tls.crt: OK`. For hostnames, the second must show each route's hostname, or the wildcard for your tunnel domain, as a `DNS:` entry. A full pass also needs a matching key, and these local checks don't show that the certificate authority (CA) is active on the tunnel.